A message between two Claude Code sessions can fail to arrive for two kinds of reasons. Either the session has no cross-session messaging at all, or the feature is on and a narrower block interferes, such as a deny rule on `SendMessage` and `ListAgents` or the receiver's inbound controls holding or dropping the text. One command tells these apart: type `/list-agents` or its alias `/peers`. When it runs, look for the narrower cause. When Claude Code doesn't recognize it, review the requirements, checking the version first with `claude --version`.